A data analyst wants a Claude agent that can run shell commands, edit CSV files and search through a folder of reports. He had started writing his own function for each of those jobs, with a schema for every one.

Claude Managed Agents includes a prebuilt toolset that supplies bash, file read/write/edit, and search tools. A single entry in the agent's `tools` list adds it. With the Python SDK, where `client` is the Anthropic client and `BETAS` is the list of beta names he passes:

```python
agent = client.beta.agents.create(
    name="report-helper",
    description="Cleans up and searches report files.",
    model="claude-sonnet-5-5",
    system="You are concise. Use tools when they help.",
    tools=[{"type": "agent_toolset_20260401"}],
    betas=BETAS,
)
```

These tools don't run on his laptop. A Managed Agents session runs on Anthropic's infrastructure, and the toolset executes inside the session's environment, the container for the agent's tools.